Having taken over a second product line, engineering manager Lars wants his morning brief to cover twice as many Slack channels and GitHub repositories. He expects the bill to double and wonders whether he can offset it.

His brief comes from the daily-brief quickstart for Claude Managed Agents, and its authors measured this case. In their tests, doubling the number of sources added roughly a third to a run's cost rather than doubling it. Those tests were run before the default model moved to Claude Sonnet 5.5, so Lars should check his own figure; `scripts/run.sh` prints each run's cost.

If he wants to spend less, or to get more depth, the setting to change is `model:` in `agents/daily-brief/agent.md`, where the model and tools sit in the frontmatter. According to the README, changing it trades depth for cost.